Whether a system entry in a Claude Messages API history faces strict placement depends on what is inside it. Text for the model counts as content, and so do the beta blocks that change tool availability. In API terms, these are `text`, `tool_addition`, and `tool_removal` blocks. An entry holding any of them gets a 400 error unless it directly follows a `user` turn (or an `assistant` turn ending in a server tool result) and then ends `messages` or precedes an `assistant` turn. On supported models such as Claude Opus 5.6, this mid-conversation system message may supply `content` as blocks or as a plain string.